**What `workflow_run.created` does not tell you**

`workflow_run.created` confirms that an agent in Claude Managed Agents (beta) started a workflow run, meaning one execution of the program it wrote. It does not confirm that work has begun. That signal is `workflow_run.status_running`, which can arrive a while later. For a run that starts idle (paused), `workflow_run.status_idle` might come before it, and that event gives no reason for the pause.